**Filtering usage by many tag values**

A finance team that wants usage for 25 project tag values can't name them all in a single call to the Usage and Cost Analytics API. Each request has to carry fewer values, because the count across the whole request may not exceed 20. Going over that total is answered with a `400` error. This rule belongs to reporting by project and project tag, which is in beta.